**Briefing: Who Builds Prototypes at Spotify**

*Context.* Boris Cherny, creator of Claude Code at Anthropic, interviewed Niklas Gustavsson, Spotify's Chief Architect and VP of Engineering, for the Office Hours series. Prototyping came up when Cherny described his own schedule. With Claude Code doing implementation in the background, he said, he now spends his time on thinking about what's next, on conversations with customers, and on far more prototyping than he had anticipated, covering external products as well as internal automations.

*How it began at Spotify.* Gustavsson said employees, non-engineers among them, started attempting AI-built prototypes inside Spotify's actual apps, despite the complexity of that code, and saw signs that it could work. In response, Spotify started building supporting infrastructure a few months before the interview. The outcome was a very simple path to an end-to-end prototype covering both the mobile apps and the backend.

*Where prototypes live.* Spotify keeps an internal app store for these prototypes. Employees use it to share what they have built and to view or try other people's work.

*Who participates.* Cherny asked whether the prototypes came from engineers or mostly from designers and product managers. Gustavsson's answer was "everyone, up to our co-CEOs," who had prototypes in the internal app store at the time. He said a number of senior executives had built good prototypes, typically of an idea they had long kept in the back of their minds. Those executives have whole engineering teams that could build such things, but the teams are focused on other work.

*Effect claimed.* According to Gustavsson, this approach lets an idea be tested "in a day instead of weeks or months," and gives the person a feel for what the thing will look like sooner than was possible before.